To send Claude a question from your own terminal or code and read its answer, pick one way of sending and one way of proving who you are. Sending is done by cURL, by the `ant` command-line interface, or by a small program built on an Anthropic SDK. Identity comes from signing in with `ant` or from creating an API key. Both credential routes start from a Claude Console account, which new developers register at https://platform.claude.com/ and existing users simply sign in to.